Status and type alone cannot separate a true Compliance API rate-limit response from the busy-server error for large transcripts: both arrive as a 429 with `rate_limit_error`. The message is unreliable as a test because its wording might change. Check `error.details.error_code` instead; the value `transcript_read_server_busy` marks the "Server busy reading large transcripts" case on the local session messages endpoint.